**sec-default and managed `env` variables**

`sec-default` is a mod, a plugin built on a hooks module, that ships inside Claude Code as the security default for organizations. One of its rules covers `$.env.set`, the call that writes the session's own environment. When a person's plugin, meaning one installed in the user tier, uses `$.env.set` to set or unset a variable that managed settings set in `env`, `sec-default` refuses it, because such a variable is the organization's to decide. An organization pins the variables its hooks rely on by setting them in managed `env`.